**Usage invoice (Claude API, paid usage contract)**

A usage invoice is the monthly bill for an organization that uses the Claude API under a paid usage contract. Anthropic aggregates the account's usage across API calls, playground chats, and other services on the account, and Stripe sends the resulting invoice at the end of every calendar month. Organizations on prepaid billing get a different document, a receipt for each usage credit purchase.